A release pipeline in a Claude Enterprise organization may need the details of one plugin version without paging through the whole history. If it knows the version ID, it puts that ID in the path. If it only wants whichever version the plugin's `latest_version_id` points to when the call arrives, it writes `latest` in place of an ID. Both forms go to the same Plugins API endpoint, `GET /v1/organizations/plugins/{plugin_id}/versions/{version}`, and both are authorized by an Enterprise Admin API key holding `read:plugins`.

```
GET /v1/organizations/plugins/plugin_01Hq3vX8kZcN2mB7pR4tY9wL/versions/latest
```